`managedMcpServers`, the Claude Desktop setting for managed MCP servers, changed its approval behavior in v19.39161.1 (2026-12-17). In a task running in Auto mode, the safety check, not an approval card, began to decide on most write tools of built-in servers. One exception remained under administrator control: tools that `toolPolicy` sets to `ask` still asked.